**Q: Someone told me Claude can use Legistry to look things up beyond my own ledgers, like notaries or whether a web address is free. True?**

That's right. For research (Recherche), the Legistry connector lets Claude search six kinds of sources: the commercial register (Handelsregister), tax offices (Finanzämter), notaries (Notare), banks (Banken), countries (Staaten) and domains. On the web address question, the connector's tool list includes `check_domain_availability`. While working on a GmbH or UG, you could ask Claude to search for a notary, look up a tax office, search the Handelsregister for a company, or check whether a domain name is available.